**Q: I assumed I could leave the OAuth state in the session after the Zoom callback and reuse it next time the user connects. Is that fine?**

It isn't. The state-parameter page in the Zoom plugin for Claude (partner-built, in anthropics/knowledge-work-plugins) treats `state`, the random value that protects an OAuth flow against Cross-Site Request Forgery (CSRF), as one-time use. Once the callback has verified that the returned state matches the session's copy, the example code removes it from the session, and it does so before the token exchange:

```javascript
// Clean up state (one-time use)
delete req.session.oauthState;

// Proceed with token exchange
const tokens = await exchangeCodeForToken(code);
```

The page marks leaving the state in the session as wrong, because a value that remains there can be reused.